An agent that hunts for bugs has to get at the source files somehow, and one option is for the developer to hand-roll that file access. The April 2026 Claude Cookbook tutorial on vulnerability detection skips that work. Its agentic find loop, the step that searches an authorized C target for memory-safety bugs, runs on the Python Claude Agent SDK and reads code through tools that Claude Code already has built in. Those tools are named `Read`, `Grep` and `Glob`.